Longer, multi-step work with Claude on desktop, web, and mobile happens in a Claude Cowork session, and on August 12, 2026, Anthropic said that this same kind of session had come to the browser. It runs in the side panel of Claude in Chrome, the extension through which Claude views pages and takes actions in them.